**I took it for granted that the Claude Sonnet 5.5 numbers dated September 24, 2026, were measured on the released model. Were they?**

They weren't. The Claude Sonnet 5.5 runs from September 24, 2026, in Anthropic's "Optimizing for cost and intelligence" guide used a pre-release build of Claude Sonnet 5.5. Anthropic also states that no attempt in those runs was answered by a fallback model, so the results aren't mixed with another model's responses. Both details are worth noting if you quote the figures: they describe a pre-release build, and every answer came from that build. To know how Claude Sonnet 5.5 performs for you, run it on your own tasks and compare.